"Another `exhausted` error from outside a model request" names the last kind of stop in Claude Managed Agents (beta) with async tools, and the only one at which your next message ends scripts on the primary thread. New calls can still run after it. The message ends scripts only if it comes before the thread goes idle, and a script that waits only on you stays open. That rule doesn't apply when the error comes as a thread starts to run again. An `exhausted` error is a `session.error` event whose `retry_status` type is `exhausted`.